**I put the Claude API retirement date for our model on the team calendar. We call it only through Amazon Bedrock, but it's the same model, so same date?**

That date may be wrong for you. Amazon Bedrock is a partner-operated platform, and on those platforms the partner sets the lifecycle dates, which can differ from the Claude API schedule. Anthropic's Model deprecations page is still where the terms Deprecated and Retired are defined, but the calendar entry should come from Amazon Bedrock's model lifecycle page, which shows the current retirement date for any model on Bedrock. For a deprecated model such as Claude Opus 4.5, look it up there.